**Q: I disabled Claude Code for my whole organization in Claude for Government, then enabled it for one directory group. The group still doesn't have it. Isn't the more specific level supposed to win?**

That rule holds for simple-value settings, but Claude Code is a product switch, which turns a whole product on or off. An off saved at the tenant or the organization takes priority over the group's on. Claude Code is already off until some level turns it on, so you don't need to save an off anywhere. On the Config page, reset the setting wherever the off was saved so that it is unset for both the tenant and the organization, then keep it turned on for the group.